The Klaviyo plugin's listing in the Claude marketplace includes three tools that are each the only one for their subject:

```
get_account_details
get_catalog_items
upload_image_from_url
```

As the names indicate, the first concerns account details, the second concerns catalog items, and the third concerns uploading an image from a URL. They sit alongside the plugin's tools for campaigns, events, metrics, flows, lists, segments and profiles.